**Q: We reach Claude through a cloud provider. I was told fast mode is a beta that only works on Anthropic's own API. Still true?**

That's not accurate. Fast mode, the higher-output-speed option for supported Claude models, is offered on four platforms: the Claude API, Claude Models on Google Cloud (Anthropic managed), Claude Models on Google Cloud (Google managed), and Microsoft Foundry.

Nor is there one release status for the whole feature, because it varies with the model. It is available for Claude Opus 5.5, for instance, but in research preview for Claude Opus 5. Some models additionally require the `fast-mode-2026-02-01` beta header in Messages API requests. Before you ship, confirm two things for your chosen model: that it has fast mode on your platform, and whether it needs that header.